**How Claude Code's Remote Control connection authenticates**

Remote Control in Claude Code keeps its live connection running on short-lived credentials. Claude Code obtains those credentials, and later renews them, using the claude.ai login saved on your machine. Two situations end the connection: claude.ai stops accepting the saved login, or Claude Code has no saved login left. In both cases Claude Code stops Remote Control and you have to sign in again. The failure can show up while Claude Code is still connecting, or later, when it renews the credentials.